**Q: Since hookify is a plugin, I assume its rule files belong in the plugin's own directory?**

They don't. Hookify rule files must be created in the `.claude/` folder of the current working directory, which is where Claude Code was started, and not in the plugin directory.

The `/hookify` command tells Claude to check whether that folder exists and, if it is missing, to create it first:

```
mkdir -p .claude
```

Each rule is then written with the Write tool, using a path relative to the working directory:

```
.claude/hookify.{name}.local.md
```

That path should resolve to the project's `.claude` directory, not the plugin's.